# Decision guide: getting your Claude work into a different account

The right approach depends on where the work is going.

**To another personal Claude account.** This isn't possible. Data from a Claude export can't be imported into a second personal account, and Anthropic doesn't support migrating data between personal accounts. An export gives you a downloaded copy of your conversation data and user data, with no path back into another personal account.

**Into a Team or Enterprise organization that you are joining.** No export is needed. You can move much of your personal account's work directly into the organization's workspace, under one condition: your personal account and your organization must use the same email address. With different addresses, the move isn't available. Even when the addresses match, not everything moves.

**Out of a Team or Enterprise organization, as a copy of your own chats.** A member can export their own data once an Owner or Primary Owner turns on "Allow members to export their own data". That export holds the member's chats and links to the artifacts they own. It leaves out the contents of uploaded files, and it doesn't yet have a separate folder for Claude Meetings (beta). A member who leaves the organization may be unable to open the artifact links afterward. This export can't be imported into another personal account either.

| Goal | Supported? |
|---|---|
| Personal account to personal account | No |
| Personal account to Team or Enterprise workspace | Yes, in part, with the same email address |
| Member downloads own chats | Yes, once an owner enables the setting |